Two features share one codebase at a company that makes crossword software: a clue generator and a hint chat. The hint chat already runs under terms where no data is kept, and an engineer wants to switch both features to Claude Opus 5.6 with a single config change. Everything runs on Claude Models on Google Cloud (Anthropic managed), where Anthropic operates the Claude API behind a Google Cloud project.

Those terms are zero data retention (ZDR), and Claude Opus 5.6 is a Covered Model. Covered Models require 30-day data retention unless the organization qualifies to use them under ZDR. The engineer's next move is to ask the Anthropic account representative whether the organization qualifies.

If the answer is no, the hint chat has two paths. It can stay on a model that has no 30-day retention requirement, or the team can look at the other ways to use a Covered Model.